**Q: Adding the wait tool to a Claude request that already uses the advisor tool got me a 400 error. My main model handles async tools fine. What am I missing?**

Check the advisor's model. The advisor tool is supported with async tools in the Messages API, but it has its own `model` setting, and that model must support async tools whenever the request has any of these:

* the wait tool
* a running result, sent while an async call is in progress
* a late result, sent after the conversation has moved on

If one of them is present and the advisor's `model` lacks async tool support, the request returns a 400 error. Point the advisor at a model that supports async tools.